Clicking through the Claude Console, a developer at a bakery chain hunts for the place to hook up a custom-cake order assistant. The assistant's identity comes from SPIRE, the reference implementation of the SPIFFE workload identity standard.

The route is Workload Identity Federation, and SPIFFE workloads use the **Custom OIDC** option:

1. Open the Workload identity page at `platform.claude.com/keys/workload-identity`.
2. Click **Connect workload**.
3. Select **Custom OIDC**.

The wizard then walks through three resources and creates them: the federation issuer (for SPIRE, the OIDC Discovery Provider's URL and how Anthropic obtains the signing keys), an Anthropic service account, and a federation rule that maps the workload's SPIFFE ID to that account. If the bakery later prefers scripted setup, the Admin API takes the same values as the wizard.